**My teammate can share skills in Claude but I can't, and we're in the same organization. What's different?**

Sharing is clearly enabled, since she sent me one this morning. We're on Enterprise and I know we were assigned different custom roles.

Your role is the thing to check. When a Claude organization uses custom roles, the organization-level sharing toggles in Organization settings > Skills aren't enough by themselves. A member's role must also have the Share skills with groups capability enabled before that member can share skills. Your teammate's role may include it while yours doesn't.

If you don't see the option to share, check with your organization owner and mention that capability by name.